A wrong deadline on the docket creates false confidence, which makes it worse than a deadline never docketed, and a "No deadline soon" result especially merits a second look. That reasoning explains why every output should end with a line sending the user to check USPTO TSDR / Patent Center, WIPO Madrid Monitor / Patentscope, EUIPO eSearch, UKIPO online records or another relevant registry before filing or paying. The reasoning and the instruction to Claude both come from the portfolio skill of Anthropic's claude-for-legal ip-legal plugin, whose computed dates are reference only and rest on public requirements as of its build date.